**`system` in beta Message Batch requests**

`system` is an optional parameter at the top level of a request's `params` on the Claude API beta endpoint `POST /v1/messages/batches`. It accepts either a string or an array of text blocks and supplies the system prompt. A system prompt gives Claude context and instructions, for example a particular goal or role.

```json
{"system": "You are a product support assistant."}
```